A weather-alert service uses Claude to draft local advisories. Its engineer ran a cleaned-up prompt, got a higher bill than before, and is about to write "cleanup increased cost" in her report.

A measured prompt-cleanup experiment shows more careful wording. The cleaned cell (one tested configuration) had a point prediction of about a 32% cost cut, with an 80% cost interval registered in advance. Both cleanup cells landed above the ceilings of their intervals. They also fell inside the cost spread of the incumbent, the existing configuration, measured later with identical settings. So "cost more" was within noise, while "missed its pre-registered cost interval entirely" was the solid finding.

For her own cost search, the engineer should register an interval before running, repeat the incumbent to learn its spread, and report only what clears that noise.